To attach a comment to a permission answer in Claude Code, focus **Yes** or **No** and press `Tab`, which opens a comment field on the focused option. This works on most permission prompts, and repeating the keypress shuts the field. Back in the prompt input, accepting the highlighted autocomplete suggestion is also done with `Tab` whenever suggestions are on display.